**Can I just join whatever path Claude sends onto my storage folder and open it?**

Not without a check. A backend for the Claude API's `memory_20250818` tool should guard against path traversal, where a path such as `../../etc/passwd` climbs out of the memory directory. The Claude Cookbook's Python handler sends every path through one method. It strips the `/memories` prefix, resolves the remainder against the base directory (`self.base`), and raises an error if the result lands outside that directory:

```python
def _resolve(self, path: str) -> Path:
    rel = path.removeprefix("/memories").removeprefix("/") or "."
    resolved = (self.base / rel).resolve()
    if not str(resolved).startswith(str(self.base.resolve())):
        raise ValueError(f"path escapes memory directory: {path}")
    return resolved
```

In production, also cap file sizes and total directory size.